`session.thread_terminated`, a beta webhook of Claude Managed Agents, applies to child threads alone. It fires when such a thread is archived or runs out of retries. When the primary thread ends, or the whole session is archived, only `session.status_terminated` appears. A subagent that completes its task becomes `idle`, not `terminated`. By contrast, an advisor thread terminates after its consultation finishes, and the threads of a workflow run terminate when the server archives them, by the end of the run.